`/commercial-legal:cold-start-interview`, the setup command of the commercial-legal plugin in anthropics/claude-for-legal, can continue an interview that was paused earlier. When it runs again and finds a paused configuration, the skill tells Claude to greet the user with: "Welcome back. You paused at [section]. Your earlier answers are saved. Pick up where we left off, or start over?" Questions that the user already answered are not to be asked again.